A chess-coaching startup is drawing up its roadmap. The prototype sends requests to `api.anthropic.com` with an API key, and the founders want to know which paths into Google Cloud are open from there.

Today the prototype uses neither Claude Models on Google Cloud offering, since API-key calls to `api.anthropic.com` fall outside both. Those calls can be moved to Claude Models on Google Cloud (Anthropic managed) by following the steps for moving from an existing Anthropic organization. After that, requests go to `claude.googleapis.com` with Google Cloud credentials, in the same request format as the Claude API.

The roadmap can change later. A team can move from Anthropic managed to Claude Models on Google Cloud (Google managed), or in the opposite direction. Each destination has separate steps, so the developer follows the ones for the offering being moved to.